A PHP developer at a chain of fitness studios, making raw HTTP calls to fetch trainers' asks for more Claude budget, tries to reach the second batch by sending `page=2`. The Spend Limits API for Claude Enterprise does not number its pages. `GET /v1/organizations/spend_limit_increase_requests` and `GET /v1/organizations/spend_limits/effective` both use an opaque cursor, a token that is passed back without being interpreted. The first response has up to `limit` rows and a `next_page` value:

```json
{ "next_page": "page_..." }
```

That value goes, unchanged, into the `page` parameter of the next request, and the loop ends when `next_page` is `null`. The filters must stay the same throughout the sequence. The SDK, under `$client->beta->organization->spendLimits` in PHP, fetches further pages during iteration, so there `limit` sets the page size rather than the total.